Travelers message a car-rental help desk all day, and a Ruby backend answers them through the Claude API. The developer wants each traced call to carry the identifier of the chat it belongs to. So far she has copied chat numbers into a separate log file and matched them to traces by timestamp.

The Anthropic Ruby SDK's OpenTelemetry support accepts a `conversation_id` on the individual request. That suits a help desk, where the value differs from one chat to the next. It is nested two levels deep: `request_options:` holds `open_telemetry:`, which holds `conversation_id:`.

```ruby
message = client.messages.create(
  model: "claude-opus-5-6",
  max_tokens: 1024,
  messages: [{role: "user", content: "Hello, Claude"}],
  request_options: {open_telemetry: {conversation_id: "conv_42"}}
)
```

Here `client` is an `Anthropic::Client`, and `"conv_42"` stands in for the identifier of the chat being answered.